An operations analyst uses Claude Code with an Asana plugin and several other connected services. She wants one check for the Asana tools alone, another for every connected-service tool, and separate ones for file handling and shell commands.

Each check is a hook, and its `matcher` decides which tools trigger it. The hook-development skill in Anthropic's plugin-dev toolkit lists common patterns that cover her four cases, where MCP means the Model Context Protocol:

```json
// All MCP tools
"matcher": "mcp__.*"

// Specific plugin's MCP tools
"matcher": "mcp__plugin_asana_.*"

// All file operations
"matcher": "Read|Write|Edit"

// Bash commands only
"matcher": "Bash"
```

The first two are regex patterns, with the Asana one narrowing the match to a single plugin's MCP tools. The third joins three tool names with pipes, and the fourth is an exact match. Matchers are case-sensitive, so she copies the capitalization as shown.